After migrating his nonprofit's trace collector to a new hostname, Anders updated the address in Terraform and applied. The destination's list of header names now reads back empty, though his configuration still contains the authentication header.

The Anthropic Terraform provider documents this for `anthropic_telemetry_destination`. Changing the scheme, host or port of `endpoint_url` must come with a change to `headers_wo_version` in the same apply, or with replacing the resource through `terraform apply -replace`. Otherwise the API removes all headers from the destination and `header_names` reads back empty. The provider does not send the headers again until `headers_wo_version` changes.

Anders recovers by changing that number and applying, which resends the headers configured in `headers_wo`. For his next move, both edits go together:

```terraform
endpoint_url       = "https://gateway.example.com"
headers_wo_version = 2
```